Permanent, and limited to a single workspace: that's how recording of Anthropic personnel's access to your data turns on in an organization that carries Enterprise Frontier Safeguards (EFS) customers' traffic, whether on Claude Platform, Claude Platform on AWS, or Claude Models on Google Cloud (Anthropic managed). A neighboring workspace gets records only if the feature was already on for the whole organization. The record is a Compliance API feature called Access Transparency, and it includes only the access that Access Transparency covers.